**The "commented sections" pattern**

Commented sections is an in-line documentation pattern from the plugin-dev plugin's command-development skill. It divides a complex multi-step Claude Code slash command into labeled parts using HTML comments such as `<!-- SECTION 1: VALIDATION -->`, `<!-- SECTION 2: ANALYSIS -->` and `<!-- SECTION 3: RECOMMENDATIONS -->`. A second comment after each label describes what that part does. The example's validation part checks for a Git repository through the !` Bash execution syntax:

```markdown
<!-- SECTION 1: VALIDATION -->
<!-- This section checks prerequisites before proceeding -->

Checking prerequisites...
- Git repository: !`git rev-parse --git-dir 2>/dev/null`
```